**Does the course start by having me feed Claude my research?**

*I figured step one of Claude Academy's AI Fluency for Scientists would be handing over my project and asking questions. What do the opening sections really cover?*

Planning comes first in AI Fluency for Scientists (beta). Before giving an AI your work, you decide how you will collaborate with it and set rules for which data you are comfortable sharing. Next comes context: AIs tend to answer generically when they lack it, so you learn what an AI needs to know and how to make that context persist between sessions. That section leaves you with an AI that knows your research, methods and goals, plus five experiments to try. The third section gives you seven habits that apply to any AI tool.